# Forum answer: "We have Legacy ZDR, so can we skip the test period?"

> Our organization has a Legacy Zero Data Retention (ZDR) arrangement. I just created a workspace with Enterprise Frontier Safeguards on Claude Models on Google Cloud (Anthropic managed) and selected our bucket. Can I replay some real production prompts as my test?

No. Legacy ZDR doesn't exempt you from the test-only period of Enterprise Frontier Safeguards (EFS, currently in beta).

Your bucket selection has to take effect first. Until it does, Sealed Safety Data, the data that your **Sealed Safety Data storage** setting sends to your bucket, might go to Anthropic-managed storage instead. That possibility holds for organizations with Legacy ZDR just as it does for everyone else. For this reason, the requests you send in this period must be test requests with no sensitive data in them. Write something harmless for the purpose, such as a request to list the colors of the rainbow.

Two details matter when you send them:

- **Use the new workspace's ID.** The test requests need it, and so does each later request that EFS should cover.
- **Know when the period ends.** Look in your organization's folder of the bucket, under `safeguards-data/slab/`. Once the first new object lands there, count 10 minutes from its arrival. Until those minutes pass, the workspace receives only test requests and your regular traffic stays on the workspaces that carry it today.

One exception applies: if another workspace already sends data to the same bucket, new objects don't show that your change took effect, so ask your Anthropic account team before sending real traffic. Also confirm on the Workspaces page of the Claude Console that **Cases, transcripts** shows your bucket.